Per-message effort levels lapse when Claude API on-demand compaction (beta `compact-2026-09-04`) summarizes the message that set them. Once the `compaction` block replaces that message, turns use the request's top-level `output_config.effort`. If the request sets no such value, they use the model's default. The fallback lasts until some later message sets an effort level again.